**Isn't `/mnt` just a folder that I can make with admin rights?**

I'm setting up a Mac as a self-hosted worker for Claude Managed Agents, and memory stores need `/mnt/memory`. On Linux that took one `mkdir`.

**Answer:** On macOS the root volume is read-only, so `mkdir` can't create `/mnt`. The workaround has two parts, and it does require administrator rights. First, create the real directory at `/System/Volumes/Data/mnt/memory`, which sits on the writable data volume. Second, add a line to `/etc/synthetic.conf` so that macOS itself creates `/mnt` as a symbolic link to `/System/Volumes/Data/mnt`. Through that link, `/mnt/memory` leads to the directory you made, and the worker can create each memory store's directory there. Memory stores in self-hosted sandboxes are in beta on the Claude API.